A podcast-summary service on the Claude API is moving to a newer model. To test the move, the developer saved summaries from the current production model as the right answers and scored the new model on how closely it matches them. The score now favors whatever sounds like the old model.

Those saved answers are gold outputs, meaning the expected results in an eval, and scoring by closeness to them is reference-match scoring. The `/claude-api build-eval` workflow flags this setup. When gold comes from a model under comparison, especially the incumbent in a migration, reference-match scoring rewards imitation of that model.

The preferred fix is a different grading method: a rubric, which scores against stated criteria, or a pairwise judge, which compares two outputs. The alternative is to have a human verify a sample of the gold summaries first, before relying on them as references.